**S&P Global - Adaptive Retrieval: An Overview**

S&P Global - Adaptive Retrieval is a plugin that appears in the Claude marketplace under the tagline "Flexible data access for complex workflows." Its listing states that the plugin is designed for open-ended, complex workflows in which the data path isn't predefined. A data path here means the sequence of data sources and queries that leads from a question to its answer. When that path is not fixed in advance, the person asking may know what they want to learn without knowing which dataset holds it.

The plugin handles this situation by starting from ordinary language. A user submits a natural language query, and the system then routes it dynamically across S&P Global data sources, a range that runs from Market Intelligence to Energy data. It generates the queries and assembles the results automatically, and those results come with citations.

Kensho built the plugin. The marketplace listing calls Kensho "S&P Global's AI innovation engine."

The design goal and the mechanism fit together. A workflow with no predefined data path needs something to choose the route at the time of the request, and in Adaptive Retrieval that job falls to the system's dynamic routing. The user supplies the question, while the system supplies the routing, the queries and the cited results.